# Worked example: reading one effective spend limit row

The Claude API's `GET /v1/organizations/spend_limits/effective` endpoint (beta organization API, Claude Enterprise organizations only) returns a `data` array of `BetaSpendSummary` rows, one for each member and period with a resolved spend limit. This excerpt omits four of a row's nine fields: `actor`, `scope`, `source` and `spend_limit_id`.

```json
{
  "amount": "50000",
  "auto_raise": {
    "expires_at": "2019-12-27T18:11:19.117Z",
    "reverts_to": {
      "amount": "50000",
      "type": "amount"
    },
    "spend_limit_increase_request_id": "spend_limit_increase_request_id"
  },
  "currency": "USD",
  "period": "daily",
  "period_to_date_spend": "12050.5"
}
```

Start with `currency`, the ISO 4217 code of the organization's billing currency. It sets the unit for `amount` and for `period_to_date_spend`, both given in minor units. For USD these are cents, so the daily limit is $500.00.

Spend so far in this daily period is 12,050.5 cents, or $120.505. The half cent appears because metered usage is not rounded to whole cents, and the string may have up to three decimal places. The remaining room is 50000 − 12050.5 = 37949.5 cents. Had the field read `"0"`, that subtraction would be unreliable, since `"0"` also appears when the spend reading is temporarily unavailable.

The `auto_raise` object shows that the limit was raised automatically. Its `expires_at` is an RFC 3339 datetime for the start of the limit's next period, and it may lie in the past because the raised amount holds until Anthropic reverts it later. The `reverts_to` type `amount` means that the member had a per-user limit before, and the revert restores it. The type `inherited` would mean there was none for this period, so the limit would be removed and any inherited limit would apply again.